**Timeline: an OpenShell sandbox from last message to teardown**

The OpenShell quickstart for Claude Managed Agents, in anthropics/claude-quickstarts, creates one NVIDIA OpenShell sandbox per session. The stages below follow it to the end.

**The session goes idle.** The script `on-work.sh` stops the sandbox. A stopped sandbox holds on to `/workspace` for its session's next message, and nothing removes it automatically.

**While the sandbox exists.** Its policy can be read from the host, where `$sandbox` holds the sandbox's name:

```sh
openshell sandbox get "$sandbox" --policy-only
openshell policy list "$sandbox"
openshell policy --help
```

The first command prints the policy the sandbox has now. The second shows its revisions and whether each one loaded. The third lists the subcommands: set, update, get, list and delete.

**Cleanup begins.** Stop every running `start.sh`, the script that polls for sessions, with Ctrl-C.

**No session is live.** Delete all the sandboxes, along with their logs, and remove the two files left by a policy check:

```sh
openshell sandbox delete $(openshell sandbox list --selector app=shs-openshell --names)
rm -f boundary.yaml sandbox.yaml
```

If there are no sandboxes to delete, the first command stops with `required arguments were not provided`. That message is harmless.

**After deletion.** Several things remain for the user to keep or remove. The agent and the environment can be archived in the Console. The session is still in place. The `shs-openshell` image goes away with `docker rmi shs-openshell`.

**The key is no longer needed.** Revoke the environment key in the Console.